**Q: I only have Slack's IDs. How do I get the matching Claude Tag API IDs?**

Filter a list request by Slack's own IDs. In the Claude Tag API (beta, Claude Enterprise only), List Slack Workspaces accepts the query parameter `slack_workspace_id`. List Slack Channels accepts `slack_workspace_id`, which is required, together with `slack_channel_id`.

Some SDKs spell these parameters differently:

| SDK | Workspace | Channel |
| --- | --- | --- |
| Java | `slackWorkspaceId` | `slackChannelId` |
| PHP | `slackWorkspaceID` | `slackChannelID` |
| C#, Go | `SlackWorkspaceID` | `SlackChannelID` |

When the channel or workspace is set up, the matching item carries the API's ID: `slch_` starts a channel ID and `slws_` starts a workspace ID.